**My assumption has always been that plain Messages API calls get the widest model support and agents trail behind. Does that hold for effort on Amazon Bedrock?**

On Amazon Bedrock the counts run the other way. The Messages API lists effort (`output_config.effort`, which controls Claude's token spend on a response) for 11 models, while Managed Agents on Amazon Bedrock lists 17.

The 11 Messages API models are Claude Fable 5.1 and Claude Fable 5; Claude Mythos 5.1 and Claude Mythos 5; Claude Opus 5.5, Claude Opus 5, Claude Opus 4.8 and Claude Opus 4.7; Claude Sonnet 5.5 and Claude Sonnet 5; and Claude Haiku 5.5. These numbers describe the platform named Amazon Bedrock. Amazon Bedrock (bedrock-runtime) is listed separately and has its own Messages API model list.